`SimpleDocTemplate` is the reportlab class that the pdf skill's advanced reference (REFERENCE.md in Anthropic's anthropics/skills repository) uses to build a report. It comes from `reportlab.platypus` together with `Table`, `TableStyle` and `Paragraph`. The document object receives an output filename, content is gathered in a list named `elements`, and `doc.build(elements)` produces the PDF. The title's style comes from `getSampleStyleSheet()`, which is imported from `reportlab.lib.styles`.

```python
from reportlab.platypus import SimpleDocTemplate, Table, TableStyle, Paragraph
from reportlab.lib.styles import getSampleStyleSheet

data = [
    ['Product', 'Q1', 'Q2', 'Q3', 'Q4'],
    ['Widgets', '120', '135', '142', '158'],
    ['Gadgets', '85', '92', '98', '105']
]

doc = SimpleDocTemplate("report.pdf")
elements = []

styles = getSampleStyleSheet()
title = Paragraph("Quarterly Sales Report", styles['Title'])
elements.append(title)

table = Table(data)
elements.append(table)

doc.build(elements)
```